**Design note: classifying write calls in an admin tool built on the Anthropic Go SDK**

Our tool logs each request by HTTP method and path. For the beta organization services in anthropic-sdk-go, the method alone does not identify the operation, since creation, updates and named actions all use POST. The log therefore keys on method and path together.

**Updates post to the path that `Get` reads.** `client.Beta.Organization.ServiceAccounts.Get` calls GET /v1/organizations/service_accounts/{service_account_id}, and `ServiceAccounts.Update` calls POST on that path with `anthropic.BetaOrganizationServiceAccountUpdateParams`. Google project data controls work the same way: `client.Beta.Organization.Providers.Google.Projects.DataControls.Get` and `Update` send GET and POST to /v1/organizations/providers/google/projects/{project_number}/data_controls. Both take the project number as a string and return `*anthropic.BetaGoogleManagedProjectDataControls`.

**Actions post to a suffixed path.** `ServiceAccounts.Archive` uses /v1/organizations/service_accounts/{service_account_id}/archive with an `anthropic.BetaOrganizationServiceAccountArchiveParams` body. `client.Beta.Organization.ExternalStorage.Activate` uses /v1/organizations/external_storage/{external_storage_id}/activate with an `anthropic.BetaOrganizationExternalStorageActivateParams` body and returns `*anthropic.BetaExternalStorage`.

```go
org := client.Beta.Organization
account, err := org.ServiceAccounts.Update(ctx, serviceAccountID, updateParams)
archived, err := org.ServiceAccounts.Archive(ctx, serviceAccountID, archiveBody)
storage, err := org.ExternalStorage.Activate(ctx, externalStorageID, activateBody)
controls, err := org.Providers.Google.Projects.DataControls.Update(ctx, projectNumber, controlParams)
```

**Consequences for the command set.** The service account commands mirror the SDK's five methods, which are `New`, `Get`, `Update`, `List` and `Archive`. We offer no delete command for service accounts, because the service has no `Delete` method. One formatter covers `New`, `Get`, `Update` and `Archive`, since all four return `*anthropic.BetaServiceAccount`.